mgdb, short for metagenomic database, is a plugin listed in the Claude marketplace. It connects Claude to a database of proteins drawn from genomes and metagenomes held in public sequence archives. The access it grants is read-only, so Claude can query and retrieve records from the database but cannot change them. The listing summarizes its purpose as exploring proteins and genomes from public archives.